A newsroom's headline suggester makes raw HTTP calls to the Claude API and resends every 500 response automatically. One request keeps failing, and the developer can find nothing wrong with it.

A 500 with the type `api_error` is an unexpected error internal to Anthropic's systems. Before resending, the code should read the response's `x-should-retry` header, and it should not retry when the value is `false`. The SDK follows this header automatically. Code written without the SDK has to honor it, along with `retry-after`, and use backoff and a retry limit.

If the error persists, the developer should contact support with the request ID, which appears as `request_id` in the JSON error body. Logging that field on each failure keeps it available.

The error type also matters: a 500 whose type is `timeout_error` is a timeout, and long-running Messages API requests should use streaming.